If the private key that signs agent identity tokens for self-hosted Claude Managed Agents leaks, act immediately. The published key set is replaced by one containing a new key and nothing else, the web host's cache is cleared, and all servers are restarted on the new key. Make sure `published_key_files` doesn't include the leaked key. To confirm the switch, look in every server's log for the new key's ID under `signing_key_id`.